**Worked Example: From Flashcards to a Shareable App with Claude Artifacts**

Artifacts are apps, tools and games that Claude builds from a description given in conversation. This example follows the flashcard case that Anthropic used on June 25, 2025, when it announced that AI capabilities could be embedded directly into artifacts, in beta.

**The starting request.** A user asks Claude for a set of flashcards on one topic. The outcome is a single-use artifact.

**The revised request.** The user instead asks Claude to build a flashcard app in which people pick their own topic and generate their own cards. The outcome is now an interactive app, which its creator can use and share more broadly.

**Sharing it.** The creator shares the artifact, and anyone is able to view it. Viewers who want the full experience sign in to a Claude account. Their plan does not matter, since any plan qualifies.

**Other ideas built the same way.** Anthropic's announcement named three more apps that a user could create simply by describing the idea to Claude:

- a creative writing assistant
- a personalized storytelling app
- a coding tutor that adjusts to different learning styles

What changed between the two flashcard requests was the thing being asked for. The first asked for finished content on a single subject, and the second asked for an app whose users choose the subject themselves.